A network administrator at a manufacturing company assumes an AI would need exotic, custom-built hacking software to work its way through an environment as large as hers. She looks for evidence either way before her next planning meeting.

Anthropic's article "AI models on realistic cyber ranges," dated January 16, 2026, challenges the assumption. Anthropic reported that the Claude models current at that time could succeed at multistage attacks on networks with dozens of hosts using only standard, open-source tools. The attacks involved several stages, the networks held dozens of machines, and the tooling was ordinary and openly available. In her notes she should mark the finding as Anthropic's, as coming from work on realistic cyber ranges, and as describing the Claude models of January 2026.